Administrators who want to decide exactly which models appear in the Claude Desktop on 3P picker, and which is the default, supply an array that takes the place of whatever the app discovers. Plain ID strings can be mixed with objects, and every object needs a `name`.

```json
[{"name": "claude-sonnet-5", "supports1m": true}, "claude-opus-4-8"]
```

Here `claude-sonnet-5` is the default because it comes first. The array is the value of `inferenceModels`, supported since version 1.2581.0.